The timeline screen in a genealogy research app is built from a home-made log: a listener copies each live update into a database while the agent works. Whenever the listener starts late, the timeline begins in the middle of the story.

That gap is expected in Claude Managed Agents (beta), because a stream delivers only the events emitted after it opens. For what already happened, list the session's past events. With no filter, `client.beta.sessions.events.list(session.id)` in the Python SDK retrieves the full event history for the session:

```python
events = client.beta.sessions.events.list(session.id)
for event in events.data:
    print(f"[{event.type}] {event.processed_at}")
```

The events are in the result's `data`. Each one has a `type`, such as `user.message` or `agent.message`, and a `processed_at` value, which the timeline screen can display side by side. A session keeps its conversation history until you delete the session.